Ravi sells industrial pumps and works mostly from his inbox. While signing in to Claude through the company gateway, he was asked for a model name and typed the Claude Sonnet 4.6 ID from an old IT note. Sign-in went through, so he assumed setup was finished. His first request about an email then failed.

In the Claude for M365 add-in, connecting doesn't show that Outlook will work. A model that Outlook doesn't support, such as Claude Sonnet 4.6, is enough to connect. Claude for Outlook needs Claude Opus 4.7 or later, or Claude Sonnet 5 or later.

An Outlook user who fills in the "Enter model name" screen must enter the ID of a model that meets two conditions: Outlook supports it, and the gateway serves it. The example that Outlook shows on that screen is a supported model. IT can tell Ravi which supported ID the gateway serves.